**Gmail connector: connect once, turn on per conversation**

The Gmail connector needs to be connected only once, from your connector settings in Claude. After that, Claude can use it in any conversation where the connector is turned on. To turn it on, select **+** at the lower left of the message box, find **Gmail** under **Connectors** or **Plugins**, and switch it on.